**Q: When I set a target with `/goal` in Claude Code, who decides whether it has been met? I'm worried about the agent declaring victory early.**

An evaluator model decides. Each time Claude tries to stop, the evaluator checks the condition you wrote and sends Claude back to work until the goal is met or the number of turns you defined is reached. Because you set the success criteria, Claude doesn't have to determine what is "good enough" and end the loop early. The Claude Code team, in its June 30, 2026 loops article, says this is why deterministic criteria such as number of tests passed or clearing a score threshold are so effective. Its example:

```
/goal get the homepage Lighthouse score to 90 or above, stop after 5 tries.
```